**Manual release of the Claude Agent SDK for Python**

A manual release is the path used when the Claude Agent SDK for Python must ship with a specific version number, for example for minor or major bumps or for non-CLI-bump changes. To start one, go to Actions → Publish to PyPI (`publish.yml`) in the anthropics/claude-agent-sdk-python repository and click Run workflow. Enter the desired version with no leading `v`, such as `0.2.0`.